Kwame moderates a writing app built on the Claude API. He is looking at one user and wants to see whether Anthropic has sent any cases involving that person's flagged messages, without scrolling through all of them.

The beta List Review Cases endpoint (`GET /v1/compliance/review/cases`) has a `user_profile_id` query parameter. It returns only cases where a message's `user_profile_id` is that ID.

```bash
curl "https://api.anthropic.com/v1/compliance/review/cases?user_profile_id=$USER_PROFILE_ID" \
    -H 'anthropic-version: 2026-10-21' \
    -H "Authorization: Bearer $ANTHROPIC_API_KEY"
```

Kwame should read the results with three points in mind. A matching case can also hold messages of other user profiles. A case stops matching once its messages' `user_profile_id` is null, so a case he saw earlier can drop out. An ID that matches no reachable case returns no cases. The call works with an Admin API key that has the `read:compliance_review_cases` scope.